**Q: I administer Claude Code for our engineering org. Can I centrally control which MCP servers people connect to, rather than leaving it to each developer?**

Yes, through managed MCP configuration, which gives an organization centralized control over the MCP servers its Claude Code users can connect to. The mechanisms serve different goals:

- `managed-mcp.json` deploys a fixed set of servers.
- `managedMcpServers` provides servers to every user.
- `allowedMcpServers` and `deniedMcpServers` restrict which servers can be used.

Choose `managed-mcp.json` when you want a fixed server set, `managedMcpServers` when you want every user to receive certain servers, and the allowed and denied settings when your aim is to limit servers.